A cleanup ticket at a landscaping company says to strip hard-coded reasoning allowances from every service and let the model decide for itself. One service, a garden-drainage estimator, runs on Claude Haiku 4.5, and the developer is about to edit it like the rest.

This one should be left alone for now. Letting Claude choose when and how much to think is adaptive thinking (`thinking: {type: "adaptive"}`), and Claude 4.5 and earlier models lack it. The only kind of thinking they support is extended thinking, written as `thinking: {type: "enabled", budget_tokens: N}` with a budget set by the developer.

The estimator therefore keeps `budget_tokens` while it stays on Claude Haiku 4.5. Getting adaptive thinking means first migrating to a more recent model: Claude 4.6 and later models and Claude Mythos Preview support it on the Claude API.